**Four misconceptions about stdin in the `ant` CLI**

Anthropic's `ant` CLI can take a request body on standard input (stdin). Habits from other Unix tools lead to some wrong assumptions about how it does so.

*"It waits for the pipe."* It does not. `ant` looks at stdin a single time and waits 10 ms at most. With `cmd | ant ...` or `ant ... < <(cmd)`, a command that has produced nothing by then is not read at all. If a required field is then missing, `ant` usually stops with a `Required flag` error.

*"No error means the body went through."* When the body is missed and every required field is already present, `ant` sends the request without the body and prints no warning. A call that succeeds proves nothing about whether stdin was read.

*"Flags add to what the body says."* The two are merged, but a flag overrides the matching top-level scalar or array field. For arrays the override is total: one `--tool` flag on `ant beta:agents create` discards the tools listed on stdin rather than joining them. Objects are less predictable. Set `model` on that beta command in the body or in flags, never both, since the side that wins can depend on the `ant` version.

*"Strings in the body are sent as written."* A string that starts with `@` is treated as a file reference, and `ant` sends the local file that it names. If a body can contain text you don't control, that text could pull a file from your machine into the request. Escape the leading character; in JSON the escaped form is `\\@`, so `"@notes.txt"` becomes `"\\@notes.txt"`.